Claude Managed Agents' multiagent orchestration lets a developer configure an orchestrator agent plus the subagents it can call, and every one of them gets its own model. That is how a frontier Claude model delegates subtasks to cheaper workers. Anthropic's measurements favored this design in only two situations. One was work exceeding a single context window, tested on an internal defect-search benchmark. The other was routine work with a long cost tail, tested on an easy slice of BrowseComp with earlier models.